**Our custom authorization rules block one part of a memory store and allow the rest. What happens to that on self-hosted Claude Managed Agents 0.18.0?**

That rule never gets consulted at the level it was written for. Releases 0.18.0 and earlier ask your own authorization service only about a whole resource, such as a memory store, and never about its parts. A denial that covers just one part therefore has no matching question to answer. Before you roll back to one of these releases, find each rule that denies only part of a resource and change it to deny the whole resource. Make the change in advance, not after the old release is serving requests.